Know how each cloud account is used before you link it, because the Verification Portal can ask you to label it internal use or customer use, and a later change can require a request to Anthropic support. The accounts to list are the ones that use Claude: AWS accounts, Azure subscriptions, Google Cloud projects (identified by project number) and your company's other Claude organizations. Cloud admins hold these IDs, which the Enterprise Frontier Safeguards (beta) application collects.